Kenji's inventory agent often asks for four lookups in one reply, and his Python code runs them one after another while a warehouse clerk waits. The `run_task()` loop in the Claude Cookbook's latency optimization guide runs one turn's tool calls side by side on a thread pool.

It first appends the reply's full `m.content`, thinking blocks included, to the history. It then returns every result as a `tool_result` block carrying its `tool_use_id`, all in one user message and in call order.

```python
history.append({"role": "assistant", "content": m.content})
uses = [b for b in m.content if b.type == "tool_use"]
with ThreadPoolExecutor(max_workers=8) as pool:
    results = list(pool.map(lambda b: call_tool(b.name, b.input), uses))
blocks = [
    {"type": "tool_result", "tool_use_id": b.id, "content": r}
    for b, r in zip(uses, results, strict=True)
]
history.append({"role": "user", "content": blocks})
```

`m` is the Claude API reply, and `call_tool` stands for Kenji's own function.